The Windsor.ai plugin lets Claude act on social media accounts. On Instagram, its marketplace listing says, it can publish image, carousel, video and story posts, and it can reply to, hide or delete comments. On Facebook Pages, LinkedIn Pages and Threads, the listed action is publishing posts. Claude asks the user to confirm each change before carrying it out.